**Q: I'm drafting the related-work part of an ML paper, and a labmate mentioned Lacuna. Is it built for that sort of job, or am I misremembering?**

You remember correctly. Lacuna describes itself as a knowledge graph of machine learning and AI research, meaning a linked body of papers, authors, venues and research directions. Its Claude marketplace listing, under the name Lacuna Research, names three intended uses: literature review, related work and prior-work checks. Writing a related-work discussion is the second of those. The third applies if you also want to check whether earlier research has already covered your idea. Lacuna Research is the connector through which Claude reaches that knowledge graph.